**The five initiating-coverage tasks compared: entry check and instruction files**

Anthropic's financial-services repository holds an equity-research skill called initiating-coverage, which produces a first-time coverage report in five tasks. Each task differs in what must be confirmed before it starts and in which files hold its instructions.

| Task | Check before starting | Main reference file | Also see |
|---|---|---|---|
| 1. Company research | None needed (independent) | `references/task1-company-research.md` | |
| 2. Financial modeling | Historical financials are available | `references/task2-financial-modeling.md` | |
| 3. Valuation | Financial model exists and is accessible | `references/task3-valuation.md` | `references/valuation-methodologies.md` |
| 4. Chart generation | Task 2 model and Task 3 valuation both exist | `references/task4-chart-generation.md` | |
| 5. Report assembly | Tasks 1, 2, 3 and 4 are all complete | `references/task5-report-assembly.md` | `assets/report-template.md`, `assets/quality-checklist.md` |

Only two tasks have supplementary material. For valuation, `references/valuation-methodologies.md` is a deep dive on DCF (discounted cash flow) and comps (comparable companies). For report assembly, `assets/report-template.md` covers the structure of the report and `assets/quality-checklist.md` covers quality checks.

The detailed instructions are kept in these separate files so that the skill itself stays lean. A loading rule comes with that design. Claude is told to load only the reference file tied to the task being performed and to read it when the task begins. The skill's warning reads: "These files are very large - do not load multiple reference files at once." A request for Task 4, for example, calls for `references/task4-chart-generation.md`, after confirming that the model and the valuation are both in place.